**What must happen before the stats show a worker**

Seeing `workers_polling` reach 1 in the queue stats on your own machine is the end of a chain of steps on the Claude API. It requires `ant beta:worker poll` to be running on the worker host. That command requires the `ant` CLI installed there, with the environment ID and environment key exported. The key has to be generated in the Claude Console, for a self-hosted environment created first, and an existing agent ID is the prerequisite. Together these steps set up a Claude Managed Agents self-hosted sandbox, available in beta with the header `managed-agents-2026-04-01`.